**Q: Our data and compliance configuration isn't supported for Claude Science in Claude yet. Is everyone's standalone app work stuck until it is?**

Not necessarily. As an Owner or Primary Owner, go to **Organization settings > Claude Science**. If **Allow members to add previous Claude Science app work** is available, it's off until you turn it on, and turning it on lets members add their work to Claude. If you use custom roles, also turn on **Add previous Claude Science app work** in **Organization settings > Roles**.

If the setting is unavailable or you leave it off, ask members to keep their own copies of the files and chats they need, which they can do without the app. Members of organizations with HIPAA compliance enabled can't add work after March 31, 2027.